**Q: I'm new to the Claude model lineup and just saw the name Mythos 5.2 in an AWS GovCloud notice. A coworker told me it's Anthropic's top model for cybersecurity. Is that right?**

Your coworker's summary matches Anthropic's own description. In its November 30, 2026 announcement that Claude Mythos 5.2 was available in AWS GovCloud (US), Anthropic called it "our most advanced cybersecurity model." That wording is Anthropic's claim about its own models as of that date. The same announcement named the intended work, which is finding and fixing vulnerabilities, and said that eligible, verified U.S. public sector security teams could use Claude Mythos 5.2 for it through Amazon Bedrock in AWS GovCloud (US).